The code for Amara's farm-inventory integration is finished, and she expects to send Anthropic a link and be done. Her README is one line, her support address is an unmonitored inbox, and the only working login belongs to her cousin's farm.

The Anthropic Software Directory Policy lists what developers of Software in Anthropic's Directories (MCP servers, Skill folders, plugins, apps, and similar) must supply alongside the code:

- Verified contact information and support channels for users with product or security concerns.
- Documentation of how the Software works, its intended purpose, and how users can troubleshoot issues.
- A standard testing account with sample data, so Anthropic can verify full functionality.
- At least three working examples of prompts or use cases that demonstrate core functionality.

Amara needs a real support channel, fuller documentation, a test farm stocked with sample inventory, and three or more prompts that work.